"Tag it to the 4Ds" is the fourth and final step of the context document exercise in Claude Academy's AI Fluency for K-12 Educators course. The context document is a short, reusable text that gives AI context about an educator, and the 4Ds are Delegation, Description, Discernment and Diligence. In this step the educator skims the finished document and marks which of their values, concerns or goals map to each of those competencies.